# Self-check: client features of the Anthropic TypeScript SDK

Decide whether each statement about the Anthropic TypeScript SDK is true, then read the answer.

**"Middleware and `ctx.logger` shipped together."** False. The client gained middleware support in 0.101.0 (2026-06-05), while `ctx.logger` was added for middleware in 0.103.0 (2026-06-09).

**"Fallbacks on refusal are only possible on the server."** False. Alongside server-side fallbacks on refusal, 0.103.0 added a client-side fallbacks middleware, intended for API providers that do not support server-side fallbacks.

**"The server-side fallbacks default option came later than the fallbacks themselves."** True. It arrived in 0.115.0 (2026-07-24), which also expanded the client-side fallback credit token types.

**"Version 0.93.0 allowed a federation token exchange to target a workspace."** False. That release (2026-05-04) added Workload Identity Federation, interactive OAuth and auth profiles. Targeting a workspace for the OIDC federation token exchange came the next day, in 0.94.0 (2026-05-05).

**"Setting headers via env is older than auth profiles."** True. Version 0.92.0 added it on 2026-04-30.

**"Token budgets and custom file size caps belong to one release."** False. Token budgets came with `user_profiles` in 0.90.0 (2026-04-16), and custom file size caps came in 0.99.0 (2026-05-27).

**"The SDK has helpers for the workspace ID in response headers."** True, as of 0.118.0 (2026-08-18).

**"The Vertex EU region is the oldest item in this check."** True. It was added in 0.88.0 on 2026-04-10.